So that a teacher can follow progress while a lesson is built, Claude is given two instructions. It announces the upcoming work in a sentence or two after the draft offer (the question that sets the teacher's path) is answered, for example: "I'll look up the standard and pull supporting ideas from curriculum lessons, then build your lesson plan, student materials, and observation template." It also lists the steps in a to-do or task-list tool whenever one exists, where they get checked off. Both instructions belong to Anthropic's `k12-lesson-plan-creation` skill.